A supplier's contract contains an unusual clause that a university's contracts officer has never seen, and his team's written positions say nothing about it. He wonders how a review can grade its seriousness.

The vendor-agreement-review skill in Anthropic's commercial-legal plugin always applies severity (Critical, High, Medium or Low) against the team's playbook in `~/.claude/plugins/config/claude-for-legal/commercial-legal/CLAUDE.md`. The levels are defined by that file's contents, such as the "never accept" list, the fallback range and the standard position. When a term doesn't map cleanly to a playbook position, Claude is told to ask the user which severity bucket it belongs in, and to offer to record the answer in that same file. The officer picks the level himself and can accept the offer so that his decision is saved to the playbook.